**Where on Kubernetes do I edit self-hosted Claude Managed Agents settings? The log is rejecting one of mine with an "invalid keys" message.**

On Kubernetes, the settings are under `server.config` in the server values file. The message itself tells you which one to look for. It takes a form such as:

```
'server' has invalid keys: {setting}
```

The name in place of `{setting}` is a setting that the release you're starting doesn't have. Open the server values file, find that setting under `server.config`, and delete it. Then run the same command again. Any log message containing `has invalid keys` is handled this way: remove the setting it names and repeat the command.